**`/fewer-permission-prompts` in Claude Code**

`/fewer-permission-prompts` is a Claude Code command for cutting down approvals when Manual mode, the permission mode where you approve most edits and commands yourself, asks too often. It scans your recent transcripts, looking for read-only Bash calls and read-only MCP calls that come up commonly. The ones it finds are added to an allowlist in `.claude/settings.json`.

```text
/fewer-permission-prompts
```